**Refresh says our org is "already managed under another Verification Portal profile". That clears up if I retry in a few minutes, right?**

Retrying isn't the fix for that message. When **Refresh** on a linked cloud account in Anthropic's Verification Portal reports “The Claude Platform organization on this account is already managed under another Verification Portal profile”, you have two options. You can sign in as an admin of that Claude Platform organization, or you can contact [Anthropic support](https://support.claude.com/en/articles/9015913-how-to-get-support).

You may be thinking of a different message, “No Claude Platform organization was found for this account”. For that one, clicking **Refresh** again in a few minutes is the right move if the organization was created recently.